Staff at a law office keep forwarding Grace, the operations manager, emails saying that their ask for more Claude spending was turned down before she has had a chance to explain why. Her script sends denials through the Claude Enterprise Admin API, which is in public beta for Enterprise organizations with usage credits enabled.

The endpoint `POST /v1/organizations/spend_limit_increase_requests/{spend_limit_increase_request_id}/deny` has a single request body field, the optional boolean `suppress_notification`. Its default is `false`, and Grace's script has been leaving it out. When it is `true`, Anthropic doesn't email the member that their spend limit increase request was denied. She adds this body to the call:

```json
{"suppress_notification": true}
```

Since the deny body has no other field, Grace gives her explanation to the member through her own channel.